Claude Opus 5.6, whose effort parameter defaults to `medium` on the Claude API, is the suggested first choice for most workloads when the right model is unclear. Two situations point to Claude Fable 5.2 instead: the work involves demanding reasoning or long-horizon agentic tasks, or evals on Opus 5.6 still fall short after effort has been raised. An organization that uses zero data retention should check the data retention requirements before it chooses either of these models.